Anthropic's clinical-note-extract skill, in the GitHub repository anthropics/healthcare, marks each extracted finding on three assertion axes: `presence` (present/absent/possible), `temporality` (current/historical/hypothetical) and `experiencer` (patient/family_member/other). A value that is absent becomes an explicit null with a reason. The made-up consult note bundled with the skill holds statements of the kinds these features cover: denied symptoms, a past condition, a condition in a family member, a diagnosis to be ruled out, a conditional "monitor for" warning, and a test marked as not performed.